**I want one helper function for CA fingerprints across our Claude Enterprise MCP tunnel installs. Do the Helm, Docker Compose and own-certificate variants share any logic, or are they three unrelated recipes?**

They share the core. On release 3.0.0 or later, each variant runs `openssl x509 -noout -fingerprint -sha256` on the certificate authority (CA) certificate and cleans up the result with the same three filters:

```bash
openssl x509 -noout -fingerprint -sha256 | cut -d= -f2 | tr -d : | tr A-F a-f
```

`cut -d= -f2` drops the label, `tr -d :` strips the colons, and `tr A-F a-f` lowercases the letters, leaving 64 hexadecimal characters. Only the input differs. Helm pipes in the base64-decoded `ca.crt` from the `mcp-tunnel` secret, Docker Compose pipes in `data/ca.crt`, and an install with your own server certificate passes `-in ca.crt` for the CA that signed its deployed `tls.crt`.